**Q: We pass intermediate context through MCP clients between retries, and I'm worried someone could edit it in transit. What's the recommended protection?**

MCP proposal SEP-2322 (Multi Round-Trip Requests, created 2026-02-03) covers this for `requestState`, the opaque string a server sends with an incomplete response and gets back on the client's retry. Where tampering is a concern, servers SHOULD encrypt the field to ensure both confidentiality and integrity. The algorithm is your choice, and AES-GCM or a signed JWT are the examples given. Encryption doesn't remove the separate rule that a server MUST always validate incoming `requestState`, and state holding user-specific data must also be cryptographically bound to the original user. Verify against the current MCP specification, since the SEP isn't updated after reaching Final status.